Two dated model IDs, `claude-haiku-4-5-20251001` and `claude-opus-4-5-20251101`, can answer from live web content with cited sources. So can `claude-sonnet-4-6`, `claude-opus-4-6`, `claude-opus-4-7` and `claude-opus-4-8`. In the 5 series the capability covers `claude-haiku-5-5`; `claude-sonnet-5`, `claude-sonnet-5-5` and `claude-sonnet-5-6`; `claude-opus-5`, `claude-opus-5-5` and `claude-opus-5-6`; `claude-mythos-5`, `claude-mythos-5-1` and `claude-mythos-5-2`; and `claude-fable-5`, `claude-fable-5-1` and `claude-fable-5-2`. Add `claude-mythos-preview`, and that is the full set of models supporting Claude Platform's web search tool.